An events company's infrastructure team has moved an internal API to a new hostname. Rafael, who administers Claude in Slack, is about to delete the token-based link to the company's systems and rebuild it with the new address.

He can edit it in place. The link is a federated connection in Claude Tag, through which Claude proves its identity with a short-lived signed token, and its allowed hosts can be changed from its connector. Rafael goes to `claude.ai/admin-settings/claude-tag`, opens the **Claude's connectors** tab under **Claude's access**, and finds the connector by name or host with the search. In the connector's **Access from** table, he opens the connection's **⋮** menu and chooses **Edit**. That opens the **Edit connection** dialog, where he updates the allowed hosts.

Hosts matter because Agent Proxy matches Claude's requests to a federated connection by destination.